**Q: I prefer editing config files to running setup commands. I assume I can declare the Linear MCP server for Claude Code in a file instead?**

Yes. The Claude Code ROI guide (`claude_code_roi_full.md` in `anthropics/claude-code-monitoring-guide`) offers this as an alternative to the `claude mcp add` CLI command. You put the server directly in your `.claude.json` file, as an entry called `"linear"` under `mcpServers`:

```json
{
  "mcpServers": {
    "linear": {
      "type": "stdio", 
      "command": "npx",
      "args": ["-y", "mcp-remote", "https://mcp.linear.app/sse"]
    }
  }
}
```

The `type` is `"stdio"`, the `command` is `"npx"`, and the three `args` match the ones that the guide's CLI command passes to `npx`: `-y`, `mcp-remote` and the URL `https://mcp.linear.app/sse`.